# Decision Guide: Approval and User Profile Errors in the Claude Messages API

Several HTTP 400 errors from `POST /v1/messages` concern what Anthropic has approved, or which user profile a request names. A user profile is the party a request is attributed to through the `anthropic-user-profile-id` header, used when acting for someone other than your organization. Read `error.details.error_code`, then choose.

**Is the code `user_profile_required`?** The request sets `billing_policy.bill_to` to `"user_profile"` without naming a profile. No approval is at issue. Put the profile to bill in the `anthropic-user-profile-id` header.

**Is it `access_transparency_not_approved`?** Access Transparency applies to the request, but Anthropic has not approved it for the request's user profile or, when there is no profile, for the organization. Three paths are open:
- Use an approved user profile.
- Use a workspace without Access Transparency, if your organization has one.
- Contact Anthropic support.

**Is it `human_review_exemption_not_approved`?** Human review is off for the request without Anthropic's approval. Approval is checked for the user profile the request names, or for the organization if no profile is named or attached to the workspace. Name an approved profile, use a workspace with human review on, or contact Anthropic support.

**Is it `cmek_not_approved` or `storage_not_approved`?** The first concerns customer-managed encryption keys, and the second concerns keeping data in a customer-owned storage bucket. In both cases Anthropic has not approved the feature for the organization, project or user profile the request applies to, or has paused or withdrawn its approval. Contact Anthropic if you did not expect this.